At a craft-brewery ordering service, the finance manager also maintains the invoice-parsing tool and needs full control over the Claude Platform area where it runs. Meanwhile, the team wants a co-founder who no longer codes taken out of that same area.

The area is a workspace, and both people hold organization roles that lock their workspace access. Organization admins and billing members cannot be removed from workspaces, and their workspace roles cannot be changed, while they hold those organization roles. One exception helps the finance manager: a billing member can be upgraded to Workspace Admin. The co-founder, an organization admin, has no such exception. Removing them, or changing their workspace access in any other way, requires changing their organization role first. Roles work differently on Claude Models on Google Cloud (Anthropic managed) and Claude Platform on AWS.